A shared Excel, PowerPoint, or Word file can reveal that Claude for M365 was used with it, because Office saves the add-in's values inside the file along with a reference to the add-in. Those values contain neither conversation content nor information about the user. Beyond the edits a user requests, the add-in writes up to two of them, `claude.fileId` and `Office.AutoShowTaskpaneWithDocument`, and Claude for Word can write a third, `claude.trackingSwitchedOn`.